A consultant who spends hours writing step-by-step instructions for Claude wonders whether that level of detail will always be needed. Anthropic offered a view in its March 2026 skill-creator announcement: as models improve, the line between "skill" and "specification" may blur. At that time a SKILL.md file, which holds an Agent Skill's instructions, was essentially an implementation plan telling Claude how to do something. Over time, Anthropic suggested, a natural-language description of what the skill should do may be enough, with the model figuring out the rest. It called skill-creator's eval framework a step in that direction, because evals, the tests of expected output for a prompt, already describe the "what." It added, "Eventually, that description may be the skill itself."